**Pull request description: make `search_hotels` strict (Python SDK, Claude Opus 5.6)**

*Change.* This adds `"strict": True` to the hotel tool, which turns on strict tool use. Tool parameters are then guaranteed type-safe when the stop reason is `tool_use`.

```python
import anthropic

client = anthropic.Anthropic()
response = client.messages.create(
    model="claude-opus-5-6",
    max_tokens=1024,
    messages=[{"role": "user", "content": "Find a Paris hotel for 2, checking in June 1, 2026"}],
    tools=[
        {
            "name": "search_hotels",
            "strict": True,
            "input_schema": {
                "type": "object",
                "properties": {
                    "city": {"type": "string"},
                    "check_in": {"type": "string", "format": "date"},
                    "guests": {"type": "integer", "enum": [1, 2, 3, 4]},
                },
                "required": ["city", "check_in"],
                "additionalProperties": False,
            },
        }
    ],
)
```

*What happens on the API side.* With the flag set, the Claude API compiles this `input_schema` into a grammar. The pipeline doing the work is the one behind structured outputs, the feature for validated JSON responses.

*Model lock-in.* None comes from this flag. The Messages API makes strict tool use available on all models, so changing `model` later keeps the feature within reach.

*Retention notes for reviewers.* The request now has two parts under different rules. The `search_hotels` schema is cached for up to 24 hours since last use. The user's hotel request and the reply are not retained beyond the API response, except when the model's own data retention requirements apply, or where retention is needed to comply with law or combat misuse.

*Zero data retention.* Sharing a grammar pipeline means sharing terms with structured outputs: eligibility is qualified, restrictions apply to Covered Models, and the JSON schema is the only thing cached.